On the to-do list of a warehouse robotics team sits an odd item: write a cron job that downloads GitHub's signing keys and re-uploads them whenever they change. The team's GitHub Actions runs will call the Claude API using GitHub-signed tokens, and someone assumed that the keys would have to be kept current by hand.

Workload Identity Federation (WIF) makes that job unnecessary. The federation issuer, the resource that registers GitHub's token issuer with Anthropic, should use discovery mode, because GitHub publishes its OIDC discovery document and its JWKS (the key set) publicly:

```json
{
  "name": "github-actions",
  "issuer_url": "https://token.actions.githubusercontent.com",
  "jwks": { "type": "discovery" }
}
```

When GitHub rotates its keys, Anthropic refreshes them automatically. These values apply both in the Claude Console's **Connect workload** wizard, under the **GitHub Actions** tile, and when they are sent to the Admin API.